**Worked Example: Sorting a Release-Notes Assistant Into Claude Managed Agents Objects**

A team wants an assistant that reads a code repository and drafts release notes. They write down everything it needs and assign each item to an agent or a session.

**Items for the agent.** The choice of model, the system prompt describing a concise release-notes writer, the tools, the MCP servers and the skills all describe capabilities and persona. They go on the agent, an object at `/v1/agents` that is persisted and versioned. The team creates it before anything else, since no session can start without it.

**Items for the session.** This week's request, "draft notes for the upcoming release," becomes the initial instructions of a session at `/v1/sessions`. A session is a stateful interaction, and it names the pre-created agent by ID along with an environment, the template for provisioning the container where tools execute.

| Need | Where it goes |
|---|---|
| Writer persona | Agent system prompt |
| MCP server definition | Agent |
| References to MCP credentials | Session vault IDs |
| Repository to read | Session resource |
| Style-guide file | Session resource |
| Memory store | Session resource |
| Follow-up requests and replies | Session conversation |

Two details stand out in the table. MCP setup is divided: the servers are part of the agent's definition, while the session carries vault IDs that refer to the credentials. Resources, meaning files, repos and memory stores, are attached at startup.

Once the session is under way it produces an event stream. That stream, in both directions, is the conversation.